# Decision guide: stay in Chat or start a task in Claude Desktop on 3P

Chat in Claude Desktop on third-party (3P) suits quick questions and drafting, while tasks have access to granted folders and a code-execution environment. Choose the surface before starting, because a chat can't promote itself. The tools that launch Code sessions or dispatch background agent tasks are removed from Chat. If a request exceeds what Chat can do, Claude tells the user and proposes starting a task.

| Need | Does Chat cover it? |
| - | - |
| Parse a spreadsheet or PowerPoint file, or analyze attached data inline | Yes, with advanced file analysis on. Claude runs code against attachments and, inside a project, files in the project's folders. Without it, Chat reads attachments only in formats that Claude understands natively. |
| See which scheduled tasks exist | Yes in Claude Desktop 20.24353.0 or later; no before that version. |
| Create, change, run, or delete a scheduled task | In 20.24353.0 or later, provided the user approves each step. Earlier versions can't create or run them from Chat. |
| Look up something from an earlier chat or task | Yes in Claude Desktop 19.56994.0 or later, where Claude can search and read them; no in earlier versions. |
| Look up something from a Code session | No. Claude can't read Code sessions from Chat. |
| Work in auto mode or another reduced-supervision mode | No. Chat stays in the default permission mode, and `autoModeEnabled` doesn't change that. |
| Hand work to a background agent | No. Start a task instead. |